**I saw a plugin called CiteLLM in the Claude marketplace. Is that one of Anthropic's own, and what does it actually do with my PDFs?**

Superdocs makes CiteLLM, so it is not Anthropic's own plugin, although its listing in the Claude marketplace carries the label "Anthropic verified". As for what it does, the listing describes it in one line: "Answers from your PDFs, cited to the exact passage and highlighted in an interactive viewer." By that description, CiteLLM draws its answers from the PDF files you supply, and an answer comes with a citation that points to the specific passage behind it. That passage is highlighted in an interactive viewer, where you can see the cited text for yourself.